Arjun writes firmware and handles reviews elsewhere, so the small pull request indicator at the bottom of his Claude Code prompt is noise to him. He would also like Claude Code to stop checking on the pull request.

The key he needs is `prStatusFooterEnabled`. It turns off the prompt footer's PR review status badge together with the pull request check behind it.

Placement is where this key differs from most. It is a global config key, one of a short group that Claude Code keeps in `~/.claude.json` instead of a settings file. It does not belong in any `settings.json` file, including the similarly named user file `~/.claude/settings.json` and the project file `.claude/settings.json`. Arjun should edit `~/.claude.json`.